Outdated tax tables led a payroll software company to switch its rate-calculator add-on to `not_available`. A developer is about to close the ticket on the assumption that Claude can no longer use it in Slack.

The ticket should stay open. When a plugin is in a Claude Tag Bundle, which gives Claude tools in Slack and loads plugins into its sessions, it can keep loading despite its installation settings. That holds for `not_available` and for a limit to a group of members.

Stopping it takes removal in three places: any list that a pipeline sends, every Bundle that holds it, and the other places where plugins are attached, which are handled in claude.ai. Bundle removals go through the Claude Tag API, a beta for Claude Enterprise organizations. Even after all of this, a session that's already running might keep the plugin.